Sprint planning at an elevator maintenance company has stalled on an estimate. The team wants its own rules applied to employees' prompts in Claude Enterprise before Claude responds, and the developer guessed he would write a plugin for every laptop.

Inference hooks need nothing installed on user devices, because the hook runs on Anthropic's servers. Developing an integration means building the AI security server, the HTTPS service that Anthropic calls for a verdict. The work covers four areas:

- **Request and verdict schemas.** The request body carries the conversation transcript, and the verdict is `allow` or `deny`, with a `deny_reason` field.
- **Signature verification.** Requests are signed according to the Standard Webhooks specification once the organization generates its signing secret.
- **Operational semantics.** For example, the verdict is due within the configured timeout, 5 seconds by default.
- **Integration patterns** for building the server.

The feature isn't available on Amazon Bedrock or Google Cloud.